**List Bundle Targets (Claude Tag, beta Organization API)**

List Bundle Targets returns the Slack channels and Slack workspaces that a Claude Tag Bundle is attached to, ordered newest first by `created_at`. A Bundle Target represents one such attachment. The list covers only channels and workspaces that the organization owns. If a Bundle is attached to anything else, it has no Bundle Target for that attachment. The endpoint is in Anthropic's beta Organization API and takes the Bundle's identifier in its path.

```
GET /v1/organizations/claude_tag/bundles/{bundle_id}/targets
```